**Config has one MODEL variable. Is that enough for the advisor tool?**

*Our wrapper around the Claude API reads a single model ID from the environment. I'm adding the beta advisor tool and wondered whether that still covers it.*

You need a second value, because such a request names two models. The top-level `model` selects the executor, the faster model that does most of the generating. The `model` inside the advisor tool entry selects the advisor, the more intelligent model consulted for guidance:

```json
{
  "model": "claude-sonnet-4-6",
  "tools": [
    {"type": "advisor_20260301", "name": "advisor", "model": "claude-opus-5-6"}
  ]
}
```

In this fragment, `claude-sonnet-4-6` executes and `claude-opus-5-6` advises. Claude Opus 5.6 requires data retention as an advisor, so an organization that doesn't meet that requirement should put `claude-opus-5-5` in the tool entry.